A school district's systems engineer has a vendor whose setup guide requires clients to be registered in advance. He registered one and received a client ID. Now he is adding the vendor's remote MCP (Model Context Protocol) server to Claude and is unsure whether the empty secret field must be filled.

In Claude's **Add custom connector** dialog, under **OAuth client**, he chooses **Your own OAuth client**, or **Use your own OAuth client** in forms that use that label. He enters the client ID he registered with the server. The secret stays blank unless the authorization server requires one.

Some servers do require it. GitHub's MCP toolset and read-only URLs, for example, need a GitHub App entered with both its client ID and client secret. The **OAuth client** setting itself appears only when neither **API key** nor **No sign-in** is chosen.